`modernize-verify`, in the code-modernization plugin for Claude Code, locates what was built according to the kind of move, where `$system` is the system name passed to the command:

- Rewrite: each folder in `modernized/$system/`
- Same-stack uplift: the working copy `modernized/$system-uplifted/`, with its units named in `BASELINE.md`
- Reimagine: each service in `modernized/$system-reimagined/`

A folder containing only test code and the files that build it, such as a parity harness, is treated as test tooling. It is listed as not judged and left out of the verdict.